Three universities have just signed up for a résumé-feedback service, and its founder expects traffic on the Claude API to outgrow both the per-minute allowance and the monthly ceiling on spending. Her first idea was to queue students overnight and deliver feedback the next morning.

She can ask for more capacity instead. On the **Rate limits** page of the Claude Console (`platform.claude.com/spending/rate-limits`), **Request tier increase** is the control for requesting higher rate limits or a higher monthly spend cap. The spend cap is the most an organization can spend on the API in a calendar month.

If a career fair is days away and the need is urgent, the contact is Anthropic support at `support.claude.com`, which can also raise limits.

The button has a different name on Claude Platform on AWS, where it reads **Request higher limits**.